**Q: For my test suite I want fixture events that look like a refused Claude Managed Agents turn. Which schemas should I model them on? I could only find `refusal_stop_details` under `messages`.**

The `refusal_stop_details` schema on `messages` belongs to Messages API responses. Claude Managed Agents session events have two refusal schemas of their own, and the Claude API reference lists both on `beta/sessions/events`:

- `beta_managed_agents_session_refusal`
- `beta_managed_agents_session_refusal_stop_details`

Copy the field definitions from those two entries. Refusals are reported by the `session.status_idle` event, so build your fixtures as that event. Cover a case where only `stop_reason.type` is `refusal` and a case where only `stop_details.type` is, because either can be the only sign. Add a turn that wasn't refused as well, where `stop_details` is `null`.